Ingrid has just become a company-level administrator for a shipping group's Claude organizations. She searches her new console for one place to set how long people stay signed in and which office networks may connect, and finds neither.

Those controls didn't move. In centralized management, which is in beta on Enterprise plans and gives the parent organization a console at admin.claude.com, session duration stays with each child organization during the beta, and each child organization keeps its own IP allowlist. Child organization admins manage both inside their own organizations.

To get matching values across the group, Ingrid asks each child organization's admins to set them. Her parent role doesn't add her to a child organization or let her sign in to it, so to work in one she must be added like any other user.